Waiting on approval and wanting an update, or ready to ask for approval in the first place? For a user profile that covers your whole application under Enterprise Frontier Safeguards (EFS) on Claude Platform, both matters go to the same people: your Anthropic account team. Organizations without an account team should instead get in touch with the Anthropic sales team at https://claude.com/contact-sales.